Marcus co-founded a US company whose science quiz app for children generates its hints through Anthropic's API. His co-founder assumes that because a large AI provider sits behind the app, the legal side of serving kids is already covered by that provider.

Anthropic's guidelines for organizations serving minors place that duty elsewhere. It is the organization's responsibility to comply with all applicable child safety and data privacy regulations. The example Anthropic names is the Children's Online Privacy Protection Act (COPPA) in the United States. COPPA is only one example, and the responsibility extends to every such regulation that applies. Marcus and his co-founder therefore need to work out which child safety and data privacy rules apply to their quiz app and comply with them. They should also state that compliance clearly on their website or similar public-facing documentation.